**Case Study: What Claude Did With a Two-Entry IT Knowledge Base**

Anthropic demonstrates retrieval, the practice of grounding Claude's responses in a fixed information set, with a single exchange about IT support.

**The setup.** The prompt began with a role: "You're our IT Support AI that draws on knowledge base data." Two entries followed, one on resetting an Active Directory password and one on connecting to the VPN. After them came the rule "When helping users, always check the knowledge base first," and then a reply format: a `<response>` wrapper with `<kb_entry>` for the entry used and `<answer>` for the reply.

**The request.** No real user question was included. The prompt instead ended by telling Claude to write some test questions for itself and answer them from the knowledge base, to make sure it understood how to use the entries.

**The result.** Claude wrote two scenarios and used the required format for each. The first came from someone locked out of email by a forgotten password, and its reply had this shape (answer text omitted):

```xml
<response>
  <kb_entry>1: Reset Active Directory password</kb_entry>
  <answer>...</answer>
</response>
```

The second came from someone at home who wanted to reach internal resources, and Claude cited "2: Connect to VPN". Neither question repeated an entry title, so Claude had paired an everyday description of a problem with the article that solves it. Both answers followed the entry's sequence. The VPN answer, for instance, went from installing GlobalProtect to entering "vpn.ourcompany.com" to logging in with Active Directory credentials.

**Using the pattern.** Because `<kb_entry>` names the entry behind every answer, a developer who reads a self-test like this one can compare each reply with the article it cites.